When a task in a Swift app calls for frontier reasoning, a bigger context, or server-side tools such as code execution and web search, it has outgrown Apple's on-device model and should go to Claude. Lightweight jobs suit the on-device model, which offers speed, privacy, and offline availability. The beta package Claude for Foundation Models makes the handoff small: both models run behind the same session type in Apple's Foundation Models framework, `LanguageModelSession`, so the app swaps the value it passes as `model:`.